Context editing and the memory tool, the Claude Developer Platform's context management features, divide the work similarly in two use cases Anthropic described on September 29, 2025. In research, the memory tool stores key findings while context editing removes old search results, building knowledge bases that improve performance over time. In data processing, agents store intermediate results in memory while context editing clears raw data, which handles workflows that would otherwise exceed token limits.